**Q: Shortest route to sending a Zoom chat message as a user?**

The Zoom Team Chat skill (`build-zoom-team-chat-app`), in the partner-built Zoom plugin for Claude, gives four steps for the Team Chat API, its user-level messaging path:

1. Confirm with the API Selection Guide that the Team Chat API is right.
2. Get credentials through Environment Setup.
3. Implement authentication with the OAuth Setup example.
4. Send a first message with the Send Message example.

The skill's own snippet for posting to a channel looks like this, with `token` as the access token:

```javascript
await fetch('https://api.zoom.us/v2/chat/users/me/messages', {
  method: 'POST',
  headers: { 'Authorization': `Bearer ${token}` },
  body: JSON.stringify({
    message: 'Hello!',
    to_channel: 'CHANNEL_ID'
  })
});
```